Soil reports from a farming co-op's member fields came back with uneven fertilizer advice. The co-op's only developer wants to investigate before spending anything more on the agent.

The job was a workflow run, the execution of a dynamic workflow that an agent writes in Claude Managed Agents (beta). Three things about it can be read with no paid turn:

- The run's phases, named and described in the `workflow_run.created` event.
- The first input of each thread, where a thread is one agent's isolated event stream. It appears as `agent.thread_message_received` on that thread's own stream.
- The `system` on the thread's `agent`, for every agent that the workflow defined.

Together they show how the fields were divided and what each helper was first told. They are not the workflow's text, which only the agent can print, in a paid turn.